An operations manager has just set up a Slack channel for vendor follow-ups and added Claude. One colleague wants to let it run unattended from day one. Another wants to approve every line forever.

The habit that suits Claude Tag (Claude in Slack) lies between them and changes over time. In a new channel, the team checks everything Claude produces at first. As the output holds up under review, they widen what Claude closes on its own. Decisions follow the same path: once the manager has seen and verified Claude's output over several tasks, he can let it make more decisions without checking in.

In practice, his early tasks end with "post it here for approval." Later tasks of the same kind can end on an objective check that Claude can observe and close itself.